An indie studio generates dialogue for game characters with a Go tool that calls Claude. Its author supplied a key and also named some saved work settings, intending them as a fallback. After upgrading to the Go SDK v2 (Claude API version `2026-10-21`), no dialogue comes back at all.

Five options supply a credential: `option.WithAPIKey`, `option.WithAuthToken`, `option.WithConfig`, `option.WithProfile` and `option.WithFederationTokenProvider`. Passing two of them to `anthropic.NewClient` is an error in v2. Since `NewClient` returns no error, every request from that client fails with it.

```go
// v1: the API key was sent and a warning was logged
// v2: every request fails
client := anthropic.NewClient(
	option.WithAPIKey(apiKey),
	option.WithProfile("work"),
)

// v2: pass the one you want
client := anthropic.NewClient(option.WithAPIKey(apiKey))
```

Keeping the key reproduces what v1 actually sent. If the profile was the intended credential, keep `option.WithProfile("work")` alone.